**Q: I finished signing in to a server from `/mcp`, it still failed, and the message shows only part of my URL. Is Claude Code calling the wrong address?**

The short URL is simply how that message is written. When authentication from `/mcp` completes and the MCP connection still fails with an HTTP status or a transport error code, Claude Code prints that code and the origin of the server's URL. The origin is the scheme and host, plus the port when the URL names one, such as `https://mcp.example.com`. The path and query never appear.

For a server in the local, project, or user scope, or in managed MCP configuration, the host appears as written, so a `${VAR}` reference stays unexpanded. A failure with no status or error code shows the error text without the origin.